**Porting EFS error handling from Python to Rust**

Searching an error's text for `error.details.error_code` works in the Anthropic Python SDK, and equally in the TypeScript, C#, Go, Java, PHP and Ruby SDKs, since each includes the whole response body when the API refuses a customer-owned storage request for Enterprise Frontier Safeguards (EFS, in beta). The same search finds nothing after a move to the Rust SDK, where the body isn't part of the text. A Rust program gets the code from the API error by calling `error_code()`.